# How to Turn On the Benevity Connector in Claude

The Benevity connector lets Claude look up nonprofits in Benevity's database. It works through Claude's support for remote connectors, and it is enabled from the Connectors area of Claude's settings. There are two setup paths, one for organization owners and one for individual users.

## Before you begin

You need a paid Claude plan. Pro, Max, Ultra, Team, and Enterprise all qualify. You do not need a Benevity account, and the connector asks for no authentication. There is also no added charge: the integration is free for every paid Claude plan.

## If you own a Team or Enterprise organization

1. Open **Admin settings > Connectors**.
2. Choose **Browse connectors**.
3. Locate **Benevity** and select it.
4. Click **Add to your team**.

## If you are an individual user

1. Open **Settings > Connectors**.
2. Choose **Browse connectors**.
3. Locate **Benevity** and select it.
4. Follow the instructions to enable it.

## Telling the two paths apart

The middle steps match, since both paths go through **Browse connectors** and the Benevity entry. They differ at the start and the end. An owner on Team or Enterprise begins in **Admin settings** and finishes with **Add to your team**. An individual begins in **Settings** and finishes by following the instructions for enabling the connector. Neither path includes signing up with Benevity or signing in to it.